Support for Roots, Sampling and Logging in the Model Context Protocol (MCP) can run past the first year of their deprecation. A specification version published inside that first year goes on supporting the three features for a further year, counted from its own release date. The arrangement depends on a one-year-per-version support policy put forward in a different SEP. This longer runway before full removal is the extended migration window described in SEP-2577, created on 2026-04-14.